**Q: We never touched the replica settings on our Helm deployment of a Claude Enterprise MCP tunnel. Can the second install for a certificate option change just keep the defaults too?**

No, because the numbers don't fit. A default Helm install has two tunnel clients, and all installs together must total at most three tunnel clients (pods and hosts), or one can be refused. Two default installs would make four. Beside one default install, set the second install's `gateway.replicaCount` to `1`, which brings the total to three. If three tunnel clients already run, there is no room for the second install yet. In that case, lower one install's count and apply the change first, and only then add the second install.